**Nightly job to detect changes in our set of linked organizations**

*My cron job fetches the organization list once and diffs it against yesterday's. Good enough?*

Periodic relisting is the right approach, as long as each pass is complete. Call the Compliance API's `/v1/compliance/organizations` endpoint and follow the `next_page` token through every page, passing it back unchanged as `page` while `has_more` is `true`. A diff built from only the first page can miss organizations.

The Activity Feed gives you a second signal, surfacing organization-membership events through these activity types:

- `org_deletion_requested`
- `org_deleted_via_bulk`
- `org_parent_join_proposal_created`
- `org_join_proposal_decided`